The lead writer at a small game studio has one rule: nobody alters the innkeeper's voice without her seeing it. The innkeeper's dialogue comes from Claude, and a programmer wants to improve its eval score over several automated rounds of prompt edits.

In an eval hill-climbing loop (run the eval, read failures, change the codebase, rerun), the default is that each round's change is applied and the result is reviewed afterward. The alternative shows each round's diff for a yes or no before it runs. That option is recommended for customer-facing copy, for legal, medical or regulated content, and for anything a human must own, which describes the innkeeper. The choice is settled during plan approval and recorded in the loop's state file, `_state.json`:

```json
{ "approve_each_round": true }
```

A value of `false` records the default apply-then-review behavior.